Carrying cell type labels over from a reference to new single-cell data with scArches has a precondition: the reference has to be a scANVI model that was trained with labels. Given such a model (`reference_scanvi` below), three calls follow in order, ending in fine-tuning for at most 100 epochs with `weight_decay` at `0.0`. The scvi-tools skill in Anthropic's bio-research plugin titles this workflow "scANVI Query Mapping with Label Transfer".

```python
reference_scanvi = scvi.model.SCANVI.load("scanvi_reference/")
scvi.model.SCANVI.prepare_query_anndata(adata_query, reference_scanvi)
query_scanvi = scvi.model.SCANVI.load_query_data(adata_query, reference_scanvi)
query_scanvi.train(max_epochs=100, plan_kwargs={"weight_decay": 0.0})
```